When Anthropic has verified the identity of a developer, that developer's plugins in the Claude marketplace are the ones described as verified. The label appears in a listing's developer tier field as "Verified". One plugin listed with this tier is the read-only YouTube channel analytics plugin from Windsor.ai, called Windsor.ai for YouTube & Video.